You replaced the client certificate and key on disk, yet a running Claude Code session shows no immediate change. That is expected, since no file watcher is involved. Two events bring the new pair into use, and the earlier one wins: a retry following a qualifying connection failure, or the first request after settings are applied. Schedule the swap ahead of the old pair's expiry, or Claude Code could load expired credentials when it next starts. These rules govern rotation of the mTLS files set in `CLAUDE_CODE_CLIENT_CERT` and `CLAUDE_CODE_CLIENT_KEY`.